Once a FastMCP server's lifespan function has opened a database connection and yielded it under the key `"db"`, individual tools need a way to reach it. The route is the tool's `Context` parameter, which FastMCP (the official MCP Python SDK's high-level framework) can inject automatically. In the Python guide of Anthropic's mcp-builder skill, the tool adds `ctx: Context` to its signature and reads the connection from `ctx.request_context.lifespan_state`.

```python
@mcp.tool()
async def query_data(query: str, ctx: Context) -> str:
    db = ctx.request_context.lifespan_state["db"]
    results = await db.query(query)
    return format_results(results)
```